**Q: I have a skill uploaded through the Claude API and I want to look up just one of its versions, not the whole skill. Which call does that?**

Use the Get Skill Version endpoint, which is part of the Claude API's beta Skills API. It is a GET request, and both identifiers go in the URL path:

```
GET /v1/skills/{skill_id}/versions/{version}
```

Replace `{skill_id}` with the skill's unique identifier and `{version}` with the version you want, either a version ID or the word `latest` for the most recent one. A successful call returns a `BetaSkillVersion` object that describes that single version of the skill.